Bytes, text or a file on disk: the form you need decides which call follows a Claude Files API download in Python. For raw bytes, call `file_content.read()`. For text, call `file_content.text()`; writing `file_content.text` without parentheses is a mistake, since it is a method and not a property, and the same goes for `read`. For a saved file, call `file_content.write_to_file("output.txt")`. All three belong to the result of `client.files.download`, which accepts files made by skills or the code execution tool and not user uploads.

```python
import anthropic

client = anthropic.Anthropic()  # SDK 0.124.0 or later

file_content = client.files.download("file_011CNha8iCJcU1wXNR6q4V8w")
data = file_content.read()
```